**Decision guide: does "From Claude Code to an AI-native SDLC" cover your question?**

"From Claude Code to an AI-native SDLC" is a webinar from Anthropic that can be watched on demand. The abbreviation SDLC means software development lifecycle. The questions below match common needs to what the session covers.

**Do you want to know how Anthropic works with large engineering groups?** The session is given by Anthropic's Applied AI team, which describes the path it follows with enterprise engineering organizations. The starting point is first use of Claude Code, and the destination is an AI-native process.

**Does it matter where the process runs and who controls it?** On the path the Applied AI team describes, the AI-native process runs in the organization's own environment. It also operates under that organization's own controls.

**Do you need a starting measurement?** The webinar teaches how to take a baseline, a record of the starting position. Every speed measure in that baseline is matched with a quality measure.

**Are you looking for a practical way to try the new process?** Viewers learn how to run one real feature through it in a hands-on workshop.

**Who is speaking?** The featured speakers are Reshmi Krishna, Applied AI Leader at Anthropic, and Louis Claxton, Forward Deployed Engineer at Anthropic.